**When a busy bucket hides whether a new workspace is connected**

An online furniture retailer already stores safety data from its support-bot workspace in its own Google Cloud Storage bucket. A developer now adds a second Claude workspace, for product descriptions, to the same bucket. He sends a test request, sees fresh objects appear, and is ready to call the job done.

Those objects prove nothing about the second workspace. The retailer uses customer-owned storage in Enterprise Frontier Safeguards (EFS), the beta Claude Platform offering that keeps Sealed Safety Data in a customer's bucket. The usual check after attaching a workspace is to watch for new objects, because an attach doesn't take effect right away. If another workspace already sends data to the bucket, new objects don't show that this particular change took effect.

In that situation, he asks his Anthropic account team before sending real traffic to the product-description workspace.